**Q: If I disable all the auto-approve options in unified Claude, it'll ask permission before every single action, including shell commands. Have I got that right?**

Only partly. In the unified Claude experience for Claude Enterprise (Chat and Cowork merged), three approval modes are involved: Skip all approvals, Automatically approve, and Always allow. Turn off all three, and Claude asks before calling a connector or using a member's linked computer. Shell and file work inside the cloud sandbox is the exception: it doesn't ask for approval, even with those modes off. The sandbox is the isolated virtual machine, managed by Anthropic, that a conversation gets when it needs to run code or work with files.